A warehouse returns agent on the Claude API waits for an inspector's verdict on damaged goods. The application also forwards courier text messages into the conversation, each one sent alone and unmarked as a new `user` message the moment it arrives.

The inspection is an async tool call, so its result can appear much later than the call. While it runs, Claude sometimes treats outside text in a `user` message as that call's result, and a courier's "item checked, all fine" could be mistaken for the verdict.

When an application relays such text, two rules apply. Its code should say where the text came from, here a message from an outside courier, and it shouldn't send the text as a `user` message on its own. Any credit to the customer should still depend on the inspector's verdict in the warehouse's own records.